`/claude-api` is a command that asks Claude for help moving a codebase to Claude Haiku 5.5. The text after the command sets the job. This form carries out the migration of an existing project:

```text
/claude-api migrate this project to claude-haiku-5-5
```

A second form only inspects the project and reports the incompatibilities, leaving every file as it was:

```text
/claude-api list what breaks moving to claude-haiku-5-5. Don’t edit code.
```

Both name the target by its Claude API model ID, `claude-haiku-5-5`.